A brief, readable line for every note that Claude Fable 5.2 writes between tool calls is available through a beta option. At the default `thinking.display` value of `"omitted"`, those notes on findings and next steps reach the client as `thinking` blocks with no text. To get a short summary of each one, send the beta header `thinking-display-updates-2026-08-18` and set the thinking display to `display: "updates"`.